Before quoting a job, a freelance integrator needs to know how much of Zoom's outbound dialing can be automated for a client that sells solar panels by phone. The Zoom Contact Center API inventory kept in the Zoom plugin for Claude answers that with its Campaigns tag, which contains 21 operations. Every one of them begins with `/contact_center/outbound_campaign/`, so a single prefix marks the whole area. Below that prefix the paths split three ways: `campaigns` for the outbound campaigns themselves, `contact_lists` for campaign contact lists and the contacts inside them, and `dnc_lists` for the phone numbers on DNC lists. Six operations touch campaigns, twelve touch contact lists and contacts, and three touch DNC phones, which gives the integrator a rough map for scoping the work.